Computing statistics over a dataset, producing an output file, and refining a script over several attempts all require code to be run as well as written. On the Claude API, Claude can do this work in Python or Bash inside a sandboxed container. The feature that supplies the container is the code execution tool. A developer deciding between Claude Platform tools would pick it when the task is analysis, file generation or repeated refinement, and would pick web search or web fetch when the task is getting information from the web.